Managing AWS credentials, IAM roles and account-level permissions is not a precondition for every team that calls Claude on Amazon Bedrock. In a company where a group needs access to the `bedrock-runtime` endpoint without handling any of those, the group can authenticate with a token instead of AWS credentials. This option is bearer token authentication, and the Anthropic SDKs and the `ant` CLI support it.